**I have API access but I'm not an owner. Can I change the company-wide Claude Tag defaults for Slack myself?**

Not through the API. The Claude Tag API (beta, Claude Enterprise organizations only) updates settings for channels and workspaces, the two nearer levels. The broadest level, your organization's Slack defaults, is changed by an organization owner in claude.ai, mostly on the **Slack** page at claude.ai/admin-settings/claude-tag/channels/slack, so ask an owner to make the edit there.

You may hear these levels called Claude Tag scopes; each level is one scope. Three is the usual count, but a code channel (one started from another channel) or a channel shared across an Enterprise Grid can have one more level.